**My Claude Code plugin has grown into a pile of commands and agents. How does Anthropic's advanced example keep a big plugin tidy?**

The advanced `enterprise-devops` example in the plugin-structure skill of Anthropic's plugin-dev plugin uses what it calls multi-level organization, with a different grouping rule for each kind of component. Commands are organized by function, into CI, monitoring and admin. Agents are separated by role, orchestration versus specialized. Skills carry rich resources: references, examples and scripts. In the directory tree, that yields paths like these:

```
commands/ci/build.md
commands/monitoring/status.md
commands/admin/configure.md
agents/orchestration/deployment-orchestrator.md
agents/specialized/kubernetes-expert.md
skills/kubernetes-ops/references/troubleshooting.md
skills/kubernetes-ops/examples/basic-deployment.yaml
skills/kubernetes-ops/scripts/validate-manifest.sh
```